**Checking a computer before installing Claude Code**

Five questions, apart from the operating system version, settle whether a setup is suitable. Does it have at least 4 GB of memory? Is the processor x64 or ARM64? Can it reach the internet? Is one of the shells Zsh, Bash, CMD or PowerShell available? Is it located in a country on Anthropic's supported-countries list? A yes to all five satisfies the hardware, network, shell and location requirements of Claude Code. A computer with 2 GB of RAM, or one kept offline, does not meet them.